**Claude Opus 5.5: what one change to a cached conversation cost**

Claude Opus 5.5 was billed $0.50 USD on the prompt side of one request after a system prompt edit, and $0.41 USD after a top-level effort change, in Anthropic's October 2026 Messages API test. A mid-conversation system message cost $0.020 USD, as did a per-message effort change. The figures are list prices on a cached conversation of about 101,000 tokens. With an earlier thinking block sent back, the system prompt edit can get a 400 error on the Claude API.